**Reloading previously loaded tools once a session has been compacted**

In Claude Code sessions that use a third-party provider, or that have feature flags or telemetry switched off, Claude can tell after compaction which tools it had loaded earlier and can load those tools a second time. This behavior dates from December 4, 2026, when version 2.1.337 listed it as an improvement to MCP (Model Context Protocol) tool calls after compaction.